**A 400 that asks for an inference profile**

When Amazon Bedrock answers a Claude request with status 400 and tells you to "Retry your request with the ID or ARN of an inference profile that contains this model," look at the model value you sent. In most AWS regions a prefix is needed, so `global.anthropic.claude-opus-5` is the form to use for Claude Opus 5, not `anthropic.claude-opus-5`. AWS's model card may list regions that accept the unprefixed form. Outside those regions, the cause of this error is passing a base model ID by itself.